The Claude for Small Business partner webinar series, a set of free live sessions in which technology partners present their connectors, was announced by Anthropic with this schedule: Notion (Sept. 25), RingCentral (Oct. 1), Zoom (Oct. 8), monday.com (Oct. 12), Expensify (Oct. 13), Apollo (Oct. 15), HubSpot (Oct. 20), Gusto (Oct. 21), Zapier (Oct. 22), Xero (Oct. 27), Clay (Oct. 28), TikTok (Oct. 29), Alignable (Nov. 5), and Atlassian (Nov. 17). Anthropic said it would add more in the following weeks.